**My question needs information from two different PDFs, and a normal RAG query handles only one at a time. Is there a Claude example for this?**

Yes. The Claude Cookbook recipe "SubQuestionQueryEngine", published March 1, 2024, covers this case in Python. It uses LlamaIndex's `SubQuestionQueryEngine`, with Claude as the LLM, to handle complex queries that stretch across several documents. The engine splits the big question into simpler sub-questions and then produces an answer from them.

The recipe's sample documents are Uber's and Lyft's 2021 10-K SEC filings, and one of its queries is "Compare revenue growth of Uber and Lyft from 2020 to 2021", a question that neither filing answers alone.